"If you adapt this lesson" is the last part of an English language arts plan from Anthropic's `k12-lesson-plan-creation` skill and comes after the exit ticket. It names the 2–3 parts the lesson depends on, each as a noun phrase with a brief reason grounded in research: the Science of Reading for K–2 phonics, and text complexity for grades 3–12. The lesson's central representation or routine is among those parts, together with a one-sentence explanation of why it matters.